**Why a private allow list can miss outside traffic**

An `allow_cidrs` list of private ranges doesn't catch an outside client that reaches a Claude apps gateway through an unlisted relay, and the gateway's public-client warning misses that client too. Both depend on the client address as the gateway resolves it, and behind an unlisted tunnel, port-forward, or load balancer that address is the relay's own, typically a private one. Neither the gateway nor anything ahead of it should be reachable from the public internet in any case. Where the relay qualifies as a trusted proxy, add it to `listen.trusted_proxies` in `gateway.yaml`.